**Where the search API key goes in Claude Desktop on 3P**

A search API key counts as a credential, which is why Claude Desktop on 3P expects it to come from the `headersHelper` script of the `websearch` entry in `managedMcpServers` and not from that entry's `headers` map. Each provider reads the key from a different header. Tavily takes a Bearer value in `Authorization`, Exa takes `x-api-key`, and Brave takes `X-Subscription-Token`. Only the `custom` provider is exempt from needing an auth header. A helper for Tavily prints JSON such as:

```json
{ "Authorization": "Bearer <api key>" }
```